**Launching a container per session and moving on**

A coding-course platform grades student projects with Claude Managed Agents (beta), using a self-hosted sandbox environment. Its Python dispatcher starts a fresh container for every job and immediately goes back for the next one. The developer realizes that the loop body ends in seconds while grading is still under way.

That matters because the work poller (`work.poller()`, the SDK helper that polls the work queue and yields claimed sessions) posts a stop signal by default once the loop body finishes with a work item. When the loop launches a sandbox and moves on, set `auto_stop` to `False` (TypeScript: `autoStop` to `false`; Go: `AutoStop` to `param.NewOpt(false)`).

The worker inside the sandbox must then post the stop when the session's work ends. Both `ant beta:worker run`, which suits a per-session sandbox's entrypoint, and `EnvironmentWorker`'s `handle_item()` do so.